A paint-matching app must look up a color code, so its developer forces the lookup tool on each Claude API request. The calls arrive reliably, but Claude never seems to weigh the customer's description of the room first.

Forcing causes this. With adaptive thinking, in which Claude thinks when the request calls for it, a `tool_choice` of `any` or `tool` yields a response that starts with the call and has no thinking block. There is a second catch: models that don't support forced tool use reject it on every request.

To give Claude room to think before the call, set `tool_choice` to `auto` and move the rule into the prompt, for example: "After considering the room's lighting, call the color lookup tool before recommending a paint." If the real concern is the shape of the tool's input, strict tool use guarantees it.